# Decision guide: warnings a reviewer may meet

The Prior Authorization Review skill, part of the anthropics/healthcare repository, drafts recommendations for health insurance payers. Its Intake & Assessment subskill raises several flags, and each calls for a different response.

**Was a procedure code rejected?** A CPT/HCPCS code fails when it is missing from the CMS Fee Schedule, deprecated, or badly formatted. The skill's decision policy in rubric.md sends such requests to PENDING status and asks for code clarification. Three choices are offered:

- If the correct code is available, provide it and rerun validation.
- If the review should proceed anyway, continue, and the recommendation will be PENDING.
- Otherwise, abort the review.

Whenever the user continues or validation fails, the subskill requires that the invalid code status be stored.

**Did a low-confidence warning appear?** During clinical data extraction, the individual extraction confidence scores are averaged into one overall figure. The skill tells Claude to warn the user when that average is under 60%.

**Is the plan commercial or Medicare Advantage?** The audit justification document must begin with the header "AI-ASSISTED DRAFT - REVIEW REQUIRED". That header explains that coverage policies reflect only Medicare LCDs/NCDs, the Medicare coverage policies the skill searches. For a commercial or Medicare Advantage review, payer-specific policies were not applied.

**Is the recommendation ready to finalize?** Not without a person. The same header states that all decisions require human clinical review before finalization.